**Worked Example: Packages and Resource Names in `anthropic_beta_environment`**

The documentation of the Anthropic Terraform provider illustrates package installation under limited networking with this `anthropic_beta_environment` resource. The name, the host and the two packages are sample values.

```terraform
resource "anthropic_beta_environment" "example_beta_environment" {
  name = "python-data-analysis"
  config = {
    cloud = {
      networking = {
        limited = {
          allow_package_managers = true
          allowed_hosts          = ["api.example.com"]
        }
      }
      packages = { pip = ["pandas", "numpy"] }
    }
  }
  description = "Python environment with data-analysis packages."
}
```

**Reading the packages.** The `packages` attribute sits beside `networking` inside `config.cloud`. Here it has one key, `pip`, which lists Python packages. Five other keys take lists of strings in the same way:

- `apt` installs Ubuntu/Debian packages.
- `cargo` installs Rust packages.
- `gem` installs Ruby packages.
- `go` installs Go packages.
- `npm` installs Node.js packages.

An optional `type` attribute also exists, with "packages" as its only available value, and the example leaves it out.

**Reading the dependency.** The network policy is `limited`, so `packages` requires `networking.allow_package_managers` to be `true`, and the example sets it accordingly. If a later update omits `packages`, the existing value is preserved.

**Reading the two names.** The string "python-data-analysis" is the environment's human-readable name, while `example_beta_environment` is the Terraform resource name. The second one is what appears in the command that imports an existing environment:

```shell
terraform import anthropic_beta_environment.example_beta_environment '<environment_id>'
```